**Four possible verdicts on a processing activity**

PROCEED, PIA REQUIRED, DPIA MANDATORY and STOP are the four labels that a data processing activity can receive when it is screened for a privacy impact assessment (PIA) or a data protection impact assessment (DPIA) in Anthropic's claude-for-legal repository. Exactly one label is assigned, and it is delivered together with reasoning, handoffs to other plugins and, where required, a table of conditions. The skill that produces this output is `use-case-triage` in the Privacy Counsel plugin, `privacy-legal`.